**Repeating Set Up Slack Channel**

Set Up Slack Channel accepts a Slack channel for which Claude Tag already holds a settings record. In that case the Claude Tag API (beta, Claude Enterprise organizations only) responds with the channel, applies whichever settings the request contains, and keeps every setting that the request omits as it was. The status is `200`. A first-time setup also answers `200`, so the status alone doesn't reveal whether the channel was new.